Claude Duet organizes conversation around a main thread that stays in one place, so it picks up where you left off. You can also start separate channels for different topics. Those channels share the same memory. Messages can be typed or recorded as voice. Claude Duet is a research preview of Claude, offered by invitation to Pro, Max, and Ultra users in the US, India, Indonesia, Brazil, and Japan.